Marta, a database engineer, is asked where a Zoom Marketplace app should keep each customer company's login credentials and preferences once dozens of companies have installed it.

The Zoom plugin's Marketplace Publishing & ISV Guide shows an example table for a multi-tenant app (one app serving many customer accounts). It stores per-customer OAuth tokens and settings, one row per installation:

```sql
CREATE TABLE zoom_installations (
    id SERIAL PRIMARY KEY,
    account_id VARCHAR(255) UNIQUE NOT NULL,
    access_token TEXT NOT NULL,
    refresh_token TEXT NOT NULL,
    token_expires_at TIMESTAMP NOT NULL,
    installed_at TIMESTAMP DEFAULT NOW(),
    settings JSONB DEFAULT '{}'
);

CREATE INDEX idx_zoom_account ON zoom_installations(account_id);
```

The `account_id` column is unique, so each Zoom account has at most one row, and an index on it supports lookups by account. Both tokens and their expiry time are required. `installed_at` defaults to `NOW()`, and `settings` is a JSONB column that starts as an empty object.